**`anthropic-version` and `anthropic_version` on a Claude for M365 gateway**

`anthropic-version` is a request header that an LLM gateway must forward to the upstream provider when the Claude for M365 Office add-ins use `gateway_api_format: anthropic`. With the `bedrock` and `vertex` formats, the SDK places `anthropic_version` in the request body instead, and the gateway must preserve it there.

```
anthropic format:        anthropic-version   (request header, forward it)
bedrock, vertex formats: anthropic_version   (body field, preserve it)
```

Dropping the header or the body field may reduce functionality or prevent the add-in from working.